A product team at a board-game publisher leaves dozens of brainstorming projects behind after each release. A developer on the company's Claude Enterprise plan is scripting a tidy-up that lists projects with their attachments, shows them to the team, and removes the ones marked obsolete.

The Compliance API handles this with a Compliance Access Key, which the primary owner or an organization owner creates in claude.ai. The key needs two scopes, which are the permissions attached to it:

- `read:compliance_user_data` covers the endpoints for chats, files, projects, project attachments, sessions, users, and group members.
- `delete:compliance_user_data` is needed in addition for deletes.

The read scope is enough for the listing step, while the removal step requires a key that also has the delete scope. A Console Admin API key can't stand in: calling these endpoints with one returns a 403.